Late in a setup checklist, an identity administrator named Hassan reaches a form field asking where users should be sent back after they approve a sign-in. His company's MCP server will be used from Claude, and he wonders whether he must collect a separate return address for every place Claude runs.

He needs only one. The auth reference of the `build-mcp-server` skill, which ships in the mcp-server-dev plugin of Anthropic's claude-plugins-official GitHub repository, gives a single OAuth callback URL for Claude's MCP client, used on all surfaces:

```
https://claude.ai/api/mcp/auth_callback
```

A callback URL is the address that the OAuth flow redirects back to. Because Claude uses this same URL on every surface, Hassan enters it once, exactly as written, and has no per-surface list to maintain.